**Q: I added a new row to the spreadsheet Claude built and the speaker total didn't change. Do I have to redo the counts myself?**

You don't. The total was probably hardcoded, meaning Claude typed in a fixed number where a formula could have gone. Ask Claude to rebuild those sections with dynamic formulas that update automatically, and name the functions if you like:

```
The speaker count and session totals should use formulas like =COUNTIF()
and =SUMIF(), not static numbers. When I add new speakers or update
session types, I need everything to recalculate automatically.
```

With formulas such as =COUNTIF() and =SUMIF() in place of static numbers, the totals recalculate whenever you add entries or change existing ones.